Amara manages an engineering team, and one of her developers holds a role in the Model Context Protocol (MCP) project. While planning next year's workload, she assumes that the role is his to keep regardless of what he does with it.

MCP's removal rule says otherwise. A role may be revoked on two grounds: Code of Conduct violations or sustained non-participation. Revocation follows appropriate review. If Amara assigns her developer elsewhere and he stops participating for a sustained period, he could lose the role on that ground alone.

He has a voluntary alternative. A role-holder may step down for any reason by telling the WG Lead (working group lead), IG Facilitator (interest group facilitator), Maintainer or Core Maintainer they work with, handing over open work, and moving to emeritus status, which keeps recognition but holds no duties or privileges.